**Recognizing and typing an MCP prompt command**

An MCP server's prompt becomes a command in Claude Code, and it has two spellings. In the command list, the server name and the prompt name are joined by a colon and followed by a marker showing that the command comes from MCP. You can also run it by typing a version built with double underscores. The patterns are:

```text
/servername:promptname (MCP)
/mcp__servername__promptname
```

The first is the listed form, and the second is the alternative that you type.